**Why can't I remove a channel or disconnect Slack in claude.ai?**

*Our Claude Enterprise organization has Claude Tag read-only mode on. I thought it only guarded values like instructions, yet claude.ai won't let me remove a channel. Is that a bug?*

It is expected behavior. Claude Tag read-only mode reaches beyond setting values. While it is on, a person can't set up a channel or remove one in claude.ai's administrative settings, and can't disconnect a Slack workspace in claude.ai. Those refusals apply to organization owners as well. Disconnecting a workspace has an extra wrinkle: the beta Claude Tag API has no endpoint for it, so an owner has to turn read-only mode off before it can be done.